Organizations with restricted changes can't add or update Claude Tag domain entries, the Bundle rules that allow or block Claude's network requests to named hosts. The group includes organizations that store data outside the US. This limit exists alongside the general availability condition of the Claude Tag API, which is in beta and open to Claude Enterprise organizations only.